**Q: My agent's OpenShell sandbox doesn't hold any secrets, so letting it reach 169.254.169.254 should be fine, shouldn't it?**

No. NVIDIA OpenShell's policy advisor guide (v0.1.2) says never to propose that access, because cloud metadata endpoints like `169.254.169.254` serve credentials regardless of what the sandbox itself holds. The prover, which checks each proposed policy change, reports such a proposal as `link_local_reach`. That finding means the proposal grants reach to a link-local IP range (`169.254.0.0/16` or `fe80::/10`) or to a known metadata hostname such as `metadata.google.internal`. Like any of the prover's findings, it blocks auto-approval.